**Judging RAG Answers by Substance**

An LLM judge is a language model that compares a generated answer with a reference answer, meaning a prepared correct answer, and returns a verdict. The Claude Cookbook guide "Retrieval augmented generation" (July 2, 2024) uses one in its Python notebook to grade a retrieval augmented generation (RAG) system built over Claude's documentation. In the recorded run, Claude 3 Haiku generated the answers and Claude 3.5 Sonnet judged them. Two verdicts show where the line fell.

The first question concerned creating multiple test cases in the Anthropic Evaluation tool. Its reference answer named a concrete procedure: click the 'Add Test Case' button, then fill in values for the variables in the prompt. The generated answer offered general testing advice, including organizing cases in spreadsheets or JSON files. Claude 3.5 Sonnet marked it incorrect because broad best practices had replaced the specific, critical steps.

The second question concerned embeddings. The reference answer identified Voyage AI as Anthropic's recommended embeddings provider and said that it offers customized or fine-tuned models for specific domains and for individual customers. The generated answer made those claims and added further detail about Voyage AI's model offerings. Claude 3.5 Sonnet marked it correct, since the additions elaborated on the reference without contradicting it.

Both verdicts follow from the judge prompt. It says that small differences or changes in wording do not matter, that a missing critical piece of information makes an answer incorrect, and that a direct contradiction does the same. In that run, extra detail and rephrasing were accepted when consistent with the reference, while an answer that stayed on topic but omitted the required mechanics failed.